The Zoom plugin's AI Companion Integration guide, in Anthropic's `knowledge-work-plugins` repository, attaches a permissions warning to Zoom's meeting summary endpoint, `GET /v2/meetings/{meetingUUID}/meeting_summary`. An admin role is required, which means standard users may not have access. According to the guide, making the app admin-managed resolves permission issues with this call.